The Intake & Assessment subskill of the Prior Authorization Review Skill, found in the anthropics/healthcare GitHub repository, draws on three MCP connectors and calls them in parallel. The NPI MCP validates the healthcare provider's credentials. The ICD-10 MCP validates the diagnosis codes and retrieves their details in a single batch call. The CMS Coverage MCP searches coverage policies, namely Medicare's NCDs and LCDs.